It is the end of the month, and Priya, who handles admin for a small landscaping crew, suspects that a fuel purchase was filed under the wrong heading and that two clients have not paid. The company keeps its books in SuperBooks, bookkeeping software for freelancers and small teams, so the SuperBooks connector lets Claude do this work from her own account. Claude can list and inspect transactions, fix a category or status, and find unpaid or overdue invoices. It can also look up or add customers, search receipts and documents, match a receipt to a transaction, and track time. Priya can ask Claude to inspect the fuel transaction, correct its category, match the station receipt to it, and then list the overdue invoices.